A developer reviewing generated science materials finds a closing question printed on every student sheet, then searches the teacher's plan and finds no mention of it. She needs to decide whether that is acceptable. Under the science reference of Anthropic's `k12-lesson-differentiation` skill, it is not.

Each student worksheet, on all three tiers (below, at and above), ends with one reflective prompt: "What are you still wondering about?" The skill tells Claude to store it as `shared.reflect_prompt` and to name it in each tier's **Worksheet tasks** line in the lesson plan. The stated reason is that "a printed task the plan never mentions is a failure." The developer's fix is to confirm the prompt closes all three worksheets and then check that each of the three tiers' Worksheet tasks lines names it.